**Our Claude prompt repeats the same rules in three places "to be safe." Is that costing us time?**

Yes, extra tokens add latency. The fewer tokens the model has to process and generate, the faster the Claude API response arrives, so aim to minimize both the input prompt and the expected output while keeping performance high. Redundant information such as your triple-stated rules is the kind of thing to remove, along with unnecessary details.

Don't cut into clarity, though. Claude lacks context on your use case, and if the instructions become unclear it might not make the inferences you intended. State each rule once, clearly and concisely, and keep the background that explains what you want.